**Code review: a shell profile for Claude Code behind an LLM gateway**

The pull request under review adds a shell profile for developers in an organization that uses customer-managed encryption keys (CMEK) on Claude Platform. Its description says: "Routes Claude Code through our gateway with telemetry off. All logs and telemetry are under our key anyway."

```bash
export ANTHROPIC_BASE_URL="https://gateway.example.com"
```

**Comment 1: the profile doesn't turn telemetry off.** A custom `ANTHROPIC_BASE_URL` means Claude Code connects through an LLM gateway or proxy. In that setup, CMEK does not apply to Claude Code's operational telemetry. The description promises that telemetry is off, so the profile needs one more variable, set to `1`:

```bash
export ANTHROPIC_BASE_URL="https://gateway.example.com"
export DISABLE_TELEMETRY=1
```

**Comment 2: the second sentence of the description is wrong about logs.** The Activity Feed, audit logs, and telemetry network traffic such as OpenTelemetry are encrypted with Anthropic's key, not ours. Claude Platform keeps them there so that a customer can maintain compliance even if the customer's key can't be used.

**Comment 3: the claim also fails for the destination settings.** An OpenTelemetry destination's settings include its name, endpoint URLs, and request headers, and all of them are under Anthropic's key. The request header values are write-only, so no API response ever returns them.

**Suggested description:** "Routes Claude Code through our gateway and sets `DISABLE_TELEMETRY` to `1`, because CMEK doesn't apply to Claude Code's operational telemetry over a gateway. The Activity Feed, audit logs, OpenTelemetry traffic, and OpenTelemetry destination settings remain under Anthropic's key."